In an Android app that uses Zoom's Meeting SDK, secrets should stay off the mobile client. The client's part is to consume short-lived tokens, while Meeting SDK signatures are generated on the server and nowhere else. This guidance comes from the environment variables reference for the Android Meeting SDK in the Zoom plugin for Claude, published under `partner-built/zoom-plugin` in the anthropics/knowledge-work-plugins repository on GitHub.